**I'm new to quality work. I assumed only inspectors write NCRs. Is that how Claude's manufacturing plugin treats it?**

No. The ncr-writeup skill in Anthropic's Claude for Manufacturing plugin defines a nonconformance report (NCR) as the formal record that something did not meet its requirement, and it says the record is written by whoever found the problem. An inspector is one such person. An operator can be another, and so can someone who has a customer complaint land in their inbox. The skill's inputs reflect that range: the finding can come from inspector notes, an operator report or a customer complaint email, and it can arrive in conversation, through Microsoft 365 mail or as pasted text.